**Defending a price to a manager**

An estimator needs to hand a manager one document and defend a price without working it out again. That document shows how the cost was built and where each part came from, which prior jobs served as comparables and how they differ, what margin was applied, and what was assumed. Each extended figure and each count of orders, lines or comparables is listed with its filter or arithmetic in a figures block that customers never see. In Anthropic's Claude for Manufacturing plugin, this is the internal cost-basis sheet produced by `quote-build`.